**Case Study: Breaking Up a Growing Notes File**

A team ran a coding agent on Claude Managed Agents and wanted it to remember project conventions. Sessions have no view of what the agent learned in previous sessions unless something persistent is provided, so the team adopted a memory store, the public beta feature built for that purpose.

Their first layout was one file, `/notes.md`. The store was mounted as a directory in the session's container, a system-prompt note made the agent aware of it, and the agent appended to the file with its regular file tools. The file kept growing toward the limit: each memory is a single text file addressed by `path`, capped at 100KB.

The team reorganized into the preferred shape, which is many small files:

- `/conventions/naming.md`
- `/conventions/testing.md`
- `/decisions/database.md`

The change left a record. Every mutation yields an immutable memory version with a `memver_` ID, scoped to the memory that changed. Each new file got a version whose `operation` was `created`, later edits produced `modified` versions, and removing `/notes.md` produced one marked `deleted`.

While sorting the old text, an engineer spotted a staging API key pasted among the notes. Memories come back verbatim, so that key had been replayed into every session that mounted the store after it was written. Deleting the memory was only half of the cleanup; the team also redacted the versions that held the key. They then moved the key into a vault `environment_variable` credential, which is where credentials, API keys and tokens belong.